Walking a local session's transcript through the Compliance API means collecting the messages on each page, then passing the returned cursor as the `page` query parameter until no cursor comes back. In the Retrieve local session messages response, the `user` and `assistant` turns are `compliance_local_session_message` objects in `data`, and the session they belong to is in `session`. The cursor is `next_page`: it starts with `page_`, is null on the last page, and should never be parsed because the format can change unannounced.